"Lessons from building Claude Code: Prompt caching is everything" is a post on the claude.com blog. It gives the design rationale for three parts of Claude Code: plan mode, deferred tool loading, and compaction. Prompt caching, the topic named in its title, is the API's reuse of the unchanged start of a request so that only new content is fully processed. The post is at https://claude.com/blog/lessons-from-building-claude-code-prompt-caching-is-everything.